**Q: As I understand it, `/claim-chart` produces a markdown table every time, whether it's a patent chart or a civil one. Is that so?**

Yes. The output rules of the `/claim-chart` skill in Anthropic's claude-for-legal repository are shared by patent mode and civil mode, and they always call for a markdown table. There is one table per claim, defense or patent claim, per target, where a target is what the elements are mapped against, such as an accused product or a body of evidence. Claude is also told to prepend the work-product header, which comes from the `## Outputs` section of the Litigation Counsel plugin's configuration file:

```
~/.claude/plugins/config/claude-for-legal/litigation-legal/CLAUDE.md
```